**Q: Something I hadn't thought about until now: what if a customer pulls my app's access to their Zoom account? How would I even find out?**

You find out through a webhook. The SaaS OAuth guide in the partner-built Zoom plugin, from Anthropic's knowledge-work-plugins repository, handles revoked access by listening on a webhook endpoint (`/webhooks/zoom` in the example) for Zoom's `app_deauthorized` event. The handler reads `payload.user_id` and deletes that user's stored Zoom tokens:

```javascript
if (req.body.event === 'app_deauthorized') {
  const userId = req.body.payload.user_id;
  await deleteUserZoomTokens(userId);
}
```

For setting up the webhook itself, the guide points to the plugin's `webhooks` skill.